**Whose settings does this session follow?**

Amara runs IT for a design agency. She sees rules in her team's Code sessions that she never deployed to any device, and she wants to know where they come from. Her team uses Claude Desktop on third-party (3P), where Code is the embedded Claude Code interface, and the inference provider is the Claude API.

In that setup, Code sessions ask Anthropic for server-managed settings, one of the ways to configure Claude Code directly. The settings requested are those of the organization that owns the credential. Changing how the credential is supplied doesn't avoid the request, because it holds for all three types:

* An API key in the Claude Desktop configuration
* An API key from a credential helper
* **Sign in with Claude Console**

Amara should find out which organization owns the credential and review that organization's server-managed settings.